**The "Available scripts" list and workflow steps in `SKILL.md`**

An "Available scripts" list in `SKILL.md`, the instruction file of an Agent Skill, names each bundled script with a short description so that the agent knows it exists. Workflow steps follow the list and instruct the agent to run the scripts with concrete commands.

````markdown
## Available scripts

- **`scripts/validate.sh`** — Validates configuration files
- **`scripts/process.py`** — Processes input data

## Workflow

1. Run the validation script:
   ```bash
   bash scripts/validate.sh "$INPUT_FILE"
   ```

2. Process the results:
   ```bash
   python3 scripts/process.py --input results.json
   ```
````